The `/logout` command and `claude update` are the core of the fix when Claude Code, Anthropic's terminal coding tool, does not offer the option to authenticate with a preferred Pro, Max, or Ultra account. Begin by logging out of the active session completely from inside Claude Code:

```
/logout
```

Then update Claude Code:

```
claude update
```

Restart the terminal completely so the change takes effect. Finally, start Claude Code and select the correct account:

```
claude
```